`message_stop` is the streaming event to wait for before sending the next turn of a message thread, the beta Messages API feature (header `message-threads-2026-08-12`) that keeps a Claude conversation on the server for a short time. The response `id` is known much earlier, because `message_start` delivers it. Store that `id`, read the stream through `message_stop`, and only then send a continue request, which carries just the new messages and names the `id`:

```json
"thread": {"type": "continue", "previous_message_id": "<previous response id>"}
```

A continue request sent before `message_stop` can return a 404.